A client that already sends the beta header for Claude Managed Agents has met the header requirement for dynamic workflows, the beta feature with which an agent writes and starts programs that run many agents. The required beta headers for the feature have one entry, and it isn't a workflow-specific value. It is the product's own header, `managed-agents-2026-04-01`.